To keep its API key off customers' phones, a small studio routes every Claude request from its iOS trail-running coach through a relay server that it has to keep online. The Swift developers want an Apple-oriented library that lets them switch the relay off.

Claude for Foundation Models is that library. It is Claude Platform's Swift package for Apple Foundation Models, and it supports App Attest as an authentication method. With App Attest, each genuine installation gets a short-lived token billed to the studio's workspace, so there is no proxy to operate. An organization admin creates an app integration in the Claude Console, and the app passes its client ID (`clid_...`) to `.appAttest(clientID:)`.

Requests must go to `api.anthropic.com`. Tokens identify the app, not the runner, so per-user logic stays in the app. Simulator builds use an API key instead. The beta package requires the OS 27 betas, and APIs might change.